**New to this. What does "Zero Trust" mean, and does it change when the thing you're securing is an AI agent?**

Anthropic's May 27, 2026 article "Zero Trust for AI agents" defines it as "trust nothing, verify everything, and assume breach has already occurred," and describes it as a proven foundation for security leaders. It does change for agents: Anthropic says the principles need new shape for agentic systems. The article names four adaptations. Identities should be cryptographically rooted, permissions should be scoped per task, memory should be protected against poisoning, and defensive operations should run at the speed of autonomous attackers.